**Writing a config map of Claude Opus versions for Google Cloud's Agent Platform. What string goes with each one from 4.6 up?**

For Claude Models on Google Cloud (Google managed), the offering that Google operates within Agent Platform, these six Opus IDs are plain names with no date attached:

| Model | Agent Platform API model ID |
| --- | --- |
| Claude Opus 5.6 | `claude-opus-5-6` |
| Claude Opus 5.5 | `claude-opus-5-5` |
| Claude Opus 5 | `claude-opus-5` |
| Claude Opus 4.8 | `claude-opus-4-8` |
| Claude Opus 4.7 | `claude-opus-4-7` |
| Claude Opus 4.6 | `claude-opus-4-6` |

One entry has a prerequisite. Requests to Claude Opus 5.6 return a 403 error unless your Google Cloud project has data sharing turned on or zero data retention approved for that model.